An IT contractor's batch script approved most of the waiting connectors, but a few came back `400`, and retrying changes nothing.

While the organization has no Connector for the listing, Approve Connector Request in the Claude Admin API cannot enable some connectors. Three error codes lead to the same fix:

- `connector_requires_setup`: enabling needs input that only claude.ai's settings can take, and `details.setup` says which input.
- `connector_previously_removed`: the organization enabled the connector earlier and has since removed it.
- `legal_attestation_required`: the organization must accept legal terms each time it enables a connector, which affects any connector.

In all three cases an owner can enable the connector in claude.ai, and doing so approves the request. The contractor routes these codes to an owner instead of retrying. This Connectors API is in beta, for Claude Enterprise organizations only, not Claude Platform (Claude Console) organizations or those with HIPAA readiness enabled.